Marta, a data analyst at a publishing house, counts lines in a stored log file to estimate how often editors use Claude Desktop on third-party (3P). The total is far too high, and many entries come from the company's web shop.

The cause lies in how the files are produced. To store Claude Desktop on 3P's OpenTelemetry logs in files, an administrator adds the file exporter or the S3 exporter to the logs pipeline of the OpenTelemetry Collector's configuration, next to the exporters already there:

```yaml
service:
  pipelines:
    logs:
      receivers: [otlp]
      exporters: [file/claude]  # plus your existing exporters
```

The files then hold every log that the pipeline receives, including logs from other applications. Naming the exporter `file/claude` does not narrow that. Since the web shop sends logs to the same pipeline, Marta's raw line count mixes both applications.